**Unfiltered DNS and no excluded internal ranges**

An operator who needs the DNS lookups of Claude Managed Agents self-hosted sandboxes filtered, or who counts on a list of internal address ranges being excluded from egress, should know that one egress mode of the `cma-sandboxes` Helm chart offers neither. Under it, DNS lookups go unfiltered, and no list of excluded internal ranges exists. Both are known gaps of the Kubernetes recipe, and the mode they apply to is `fqdnGke`, selected through `egress.mode`:

```yaml
egress:
  mode: fqdnGke
```